**Example agents for the Claude Agent SDK**

The Claude Agent SDK can be used to build many kinds of agents, and Anthropic's September 29, 2025 article names four:

- Finance agents help evaluate investments by accessing external APIs, storing data and running code for calculations.
- Personal assistant agents book travel, manage calendars, schedule appointments and put together briefs.
- Customer support agents handle high-ambiguity requests such as service tickets, escalating to humans when needed.
- Deep research agents search file systems, synthesize and cross-reference information from multiple sources, and generate detailed reports.